`read:org_audit` gives way to four scopes when a key that holds it is replaced by a key under Centralized Management, the kind that works across all organizations under a parent that includes a Claude Enterprise organization. On the new key, select `read:compliance_activities`, `read:compliance_user_data`, `read:compliance_org_data`, and `read:rbac_groups`. If the program reads members, invites, or custom roles, additionally create a `read:members` key in each organization.